**What passes and what fails in math differentiation output**

The math reference of the `k12-lesson-differentiation` skill, part of anthropics/k12-teacher-skills, often defines a requirement for Claude by naming the version that falls short. The skill produces a teacher plan and three student worksheets for the Below, At and Above tiers.

| Item | Meets the rule | Falls short |
|---|---|---|
| Scoping, when tier scope is unspecified (rule R8) | One combined question | Several separate questions |
| UDL features (sentence stems, vocabulary glossary) | All three worksheets, per rubric item O5 | Below worksheet only |
| Mid-lesson checkpoint | A named trigger or artifact during work time | "Circulate and observe" |
| Exit ticket sorting | Lesson-specific criteria for Got it, Almost there and Needs re-teaching | Generic bucket labels |
| Misconception watch | One note-style `callout` after the Tier Design table | Notes buried in the table or a paragraph |

The combined question checks two things together: whether below / at / above grade-level tiers are the right three, and whether any learners have specific needs. It also tells the teacher that UDL defaults will apply if none are named. Those features belong to a set of three silent defaults, the other two being the below / at / above tiers and a scope covering the full lesson through the exit ticket.

The checkpoint and the sorted exit ticket are both mandatory parts of the plan's Formative Check section, so neither substitutes for the other. The misconception watch pairs an error pattern with a prompt the teacher can use, and it is limited to 2 sentences for each tier that needs one.